**Q: I attached a spreadsheet in a Chat conversation in Claude Desktop on third-party (3P), and my project has a folder of notes. Can Claude edit either of them in place?**

A: No, both are read-only in Chat. Claude can read files you attach to the conversation, but it can't change them. Project folders work similarly: when the conversation is inside a project, Claude can list and read the files in folders that were added to that project in Claude Desktop, and it can't modify them. The folder access depends on the conversation being inside the project. If you want a changed version of a file, Claude can create one in the conversation's own scratch directory, its working area for new files, and offer it to you for download or preview.